**Glossary of derived metrics in the Zoom plugin's reporting examples**

The usage-reporting guide of the partner-built Zoom plugin, kept in Anthropic's knowledge-work-plugins GitHub repository, computes several figures in JavaScript from Zoom report data. Each term below is a name used in that code.

**`totalMeetings`, `totalMinutes`, `totalParticipants` (monthly).** These are the sums of `meetings`, `meeting_minutes` and `participants` over every entry in the `dates` array of Zoom's daily usage report.

**`averageMeetingDuration`.** This equals `total_meeting_minutes / total_meetings`, and it is set to 0 when the report has no dates.

**`peakDay`.** The day with the most meetings is chosen as the peak day:

```javascript
peakDay: daily.dates.reduce((max, d) => 
  d.meetings > max.meetings ? d : max, { meetings: 0 }
)
```

**`peakConcurrent`.** Within a single meeting, this is the most people present at the same moment. Every participant contributes +1 at `join_time` and -1 at `leave_time`, the events are put in time order, and the largest running total is kept.

**`attendanceRate`.** For a webinar, attendees are divided by registrations, where registrations are participants plus absentees.

**`qaParticipation` and `pollParticipation`.** Each divides the number of unique emails that took part by the number of attendees. These two and the attendance rate are multiplied by 100 and formatted with `toFixed(1)`, giving percentages with one decimal place. In a hypothetical webinar with 80 participants, 20 absentees and 10 unique Q&A emails, the attendance rate is 80.0 and Q&A participation is 12.5.

**`totalQuestions` and `averageAttendanceDuration` (webinar).** The first is the length of the Q&A list, and the second averages each participant's `duration`.